**Running Amazon Bedrock in a different region from IAM Identity Center**

An organization may have IAM Identity Center in one AWS region and use Amazon Bedrock in another. Claude Code supports that arrangement with an AWS SSO profile, because the two regions aren't required to be the same. The region that Claude Code contacts for role credentials is the one recorded in the profile itself, under the name `sso_region`.